# How to install a plugin from the claude-plugins-official marketplace

`claude-plugins-official` is a plugin marketplace for Claude Code. It is hosted in the GitHub repository anthropics/claude-plugins-official, which is also where Anthropic keeps its own plugins for Claude. Plugins are installed directly from the marketplace through Claude Code's plugin system.

**Step 1: Decide whether you trust the plugin.** The repository's README asks users to be sure they trust a plugin before installing it, updating it or using it. Anthropic does not control which MCP servers, files or other software a plugin includes, and it cannot verify that plugins will work as intended or that they won't change. The README directs users to each plugin's homepage for more information.

**Step 2: Install it.** If you know the plugin's name, run this in Claude Code, putting the name in place of `{plugin-name}`:

```
/plugin install {plugin-name}@claude-plugins-official
```

If you would rather look through what is available, browse for the plugin here:

```
/plugin > Discover
```

**Step 3: Know how bundled skills are named.** Some marketplace entries are skill-bundle plugins, meaning that the entry itself declares a list of skills, each one a directory containing a `SKILL.md` file. Claude Code registers every such skill under a two-part name, with the plugin's name first and the skill's name after a colon:

```
<plugin-name>:<skill-name>
```

**Step 4: Repeat the trust check later.** The README's warning covers updating and using a plugin as well as the first install, and Anthropic states that it cannot verify that a plugin won't change.